The Benchling integration lets Claude search the full breadth of a customer's Benchling environment when it sends a query. Three kinds of data are covered: experimental results and study data; notebook content such as text and attachments; and structured records like registry items, inventory, and templates. All results follow the access permissions already set in Benchling, so people see only the data they are meant to see.